Consider two Bundles attached to one Slack workspace, one allowing a request and the other blocking it, with nothing matching at the channel level. In an environment hosted by Anthropic, Claude Tag refuses that request. Had the workspace level held only the allow rule, or only a matching Bundle credential, the request would have passed. Within the first level that has any match, Agent Proxy lets the block entry win over both allow entries and credentials. Such entries belong to the Claude Tag API, a beta limited to Claude Enterprise organizations.